The `generate-account-plan` command of the partner-built Common Room plugin ends its process with synthesis, where Claude combines all data into a structured account plan. When the user's company context is available, Claude is told to tailor three parts of the plan to the user's product and ICP (ideal customer profile): the executive summary, the opportunities and the action items. The command points to `references/my-company-context.md` for that context.